Alts-brief, a skill in Anthropic's Claude for Financial Advisors plugin, sets out how to name a table row when iCapital supplies only an internal product id. If Addepar is connected, Claude is to use the fund name, strategy and vintage year that Addepar returns and attribute them to Addepar. If it is not, the row carries the identifier that iCapital gave, the brief says the name isn't available, and Claude offers to take the name from the advisor or from an uploaded statement.